Testing a draft AI usage policy against a particular regulation or guidance is a pre-adoption job for `/ai-governance-legal:reg-gap-analysis`. Two other jobs wait until the policy has been adopted: training notes for each use case can come from `/ai-governance-legal:aia-generation`, and the conformance of vendors referenced in the policy should be checked with `/ai-governance-legal:vendor-ai-review`. These three skills are handoffs listed by policy-starter, the drafting skill in the ai-governance-legal plugin of Anthropic's claude-for-legal GitHub repository.